**Worked example: sorting a product's Claude traffic into three workspaces**

Suppose a software company runs a product on Claude, has Legacy zero data retention (ZDR), and has accepted Anthropic's terms as an eligible platform for offering ZDR on Covered Models. It serves two customers, Northwind and Harbor, and its engineers run a nightly eval suite.

The company starts by confirming eligibility. Northwind is eligible for ZDR, and Harbor is not. An organization Owner then signs in to the Claude Console (an Admin could also do this) and opens the Workspaces page. She clicks "Create workspace," enters "Eligible customers," and clicks "Create workspace" again. Two more rounds produce "All other customers" and "Internal," all in the same organization.

The company's older workspace already had spend and rate limits configured, but new workspaces copy nothing from other workspaces. She checks data residency and the spend and rate limits on all three before any request is sent.

The traffic then sorts this way:

| Request | Workspace |
|---|---|
| A Covered Model request for Northwind | Eligible customers |
| A Covered Model request for Harbor | All other customers, with 30-day data retention |
| The nightly evals, development, and testing | Internal |

Harbor's Covered Model requests wait until 30-day retention is active on its workspace.

Customer identity travels with the traffic too. Each request made for Northwind includes Northwind's user profile ID, and each request made for Harbor includes Harbor's. The company marks Northwind as eligible on its profile and leaves Harbor unmarked.